**I'm new to Claude Managed Agents and would love something I can paste into a terminal. I have a session ID and a thread ID. What's the curl command to archive the thread?**

Set `SESSION_ID`, `THREAD_ID` and `ANTHROPIC_API_KEY` in your shell, then run this against the Claude API:

```bash
curl https://api.anthropic.com/v1/sessions/$SESSION_ID/threads/$THREAD_ID/archive \
    -X POST \
    -H 'Content-Length: 0' \
    -H 'anthropic-version: 2026-10-21' \
    -H 'anthropic-beta: managed-agents-2026-04-01' \
    -H "Authorization: Bearer $ANTHROPIC_API_KEY"
```

Both IDs sit in the URL, and the request carries no body, which matches the `Content-Length: 0` header. The endpoint is in beta, and the `anthropic-beta` header names the Managed Agents beta. On success you get HTTP 200 and the session thread object as JSON.